**I inherited an old codebase. I figured I'd run `/security-review` in Claude Code to audit all of it, maybe point it at the live site too. Will that work?**

It won't. `/security-review` covers only the changes on your current branch, and the security-guidance plugin targets changes that Claude is writing. For code you already have, there are two routes.

You can ask Claude in a session to review a specific file or directory for vulnerabilities. For a deeper look, the Claude Security plugin runs a multi-agent scan of the whole repository.

The live site is out of reach with either route. The review reads the source code in your checkout, not a running site or deployed service.